**Q: Long browsing sessions, dozens of clicks. Won't attaching the tab inventory every time fill Claude's context with repeated tab lists?**

No, repeats aren't rendered. In the Claude API's browser use tool (`browser_toolset_20260801`), Claude never receives your `browser_state` block directly. The API converts it into a Tab Context footer, a short text listing of open tabs placed after the result's text, and that footer is deduplicated. If a later result reports exactly the same tab state, the API doesn't render it again.

You therefore don't need change detection of your own to keep the context lean, and populating the block liberally costs nothing. The block's usual rules still apply: `tabs` is always the complete inventory, a `tool_result` holds at most one such block, and a result with `is_error: true` holds none.